**Our gateway exposes Claude Opus 4.8 under an in-house name like `prod-opus`. Routing is fine, so shouldn't Claude for Outlook accept that alias?**

Correct routing isn't enough. On an LLM gateway that uses `gateway_api_format: anthropic`, Claude for Outlook works out the model family and version by reading the ID itself, and `prod-opus` doesn't carry the version. An alias is accepted when it contains the complete Anthropic model ID of the supported model that it routes to. Prefixes and suffixes are fine, as in `prod-claude-opus-4-8` or `claude-sonnet-5-eu`. Keep both the family and the version in the name, and write the version with hyphens, so 4.8 becomes `4-8`. The model behind the alias must be one that Outlook supports: Claude Opus 4.7 or later, or Claude Sonnet 5 or later.